A fleet-tracking vendor plans to have customers type their server address into a field in Claude before the connector connects. The same roadmap includes letting new customers create an account at the moment they add the connector.

These two plans conflict. Sign-up from your connector, available in the beta of signing in with Claude, relies on a dialog box with **Continue with Claude**. Claude displays no such dialog box when the connector shows a form in Claude before it connects. A field for a server URL counts as a form, and so does a region picker or any other required field.

The form has a second effect in the Claude Console: the connector can be missing or have no test button. A vendor who sees either symptom should check whether the connector displays a form before connecting.